**Decision guide: does the Delinea Secret Server plugin cover your task?**

The questions below compare a task with what the Claude marketplace listing for the Delinea Secret Server plugin says it can do. Each answer reports the listing's own claims.

**Which system does the task involve?** The plugin is for working with two Delinea products from Claude: Delinea Secret Server and the Delinea Platform. A task in either one falls within the systems that the listing names.

**Does the task call for a secret?** The listing covers two actions here, finding secrets and using them. It attaches a condition to this work, stating that it is done "without exposing passwords."

**Is a report the goal?** Running SQL reports is one of the listed functions. SQL is a language for querying databases.

**Is the task administrative?** Check the object against the five that the listing says the plugin manages.

| The task concerns | Function stated in the listing |
|---|---|
| A secret | Find it and use it, with passwords not exposed |
| A SQL report | Run it |
| A folder | Manage it |
| A user, group or role | Manage it |
| An access request | Manage it |

As an example, take an administrator who has three jobs in Delinea Secret Server: deal with an access request, look after a group, and run a SQL report. Access requests and groups both appear among the objects the plugin manages, and SQL reports are named separately, so all three jobs match functions that the Delinea Secret Server plugin advertises for use from Claude.